**A tutoring chat with easy and hard moments**

A math tutoring app on the Claude API handles mostly routine messages, with an occasional tough proof. Testing showed that a cheaper setting handles the routine messages but misses the proofs. The developer's workaround switches the request-wide setting mid-conversation, and cache savings vanish each time.

That test result is a mixed effort curve: some tasks flip between effort levels while others don't. Effort scales thinking and tool-call depth on Claude models that expose it. With a mixed curve, effort can vary between user turns, so routine turns run at the lower setting and effort rises only for turns that need it.

The per-message form of effort is the one to use, because it keeps the cached prefix. Changing top-level `output_config.effort` mid-session invalidates the cache, which explains the symptom. Before switching, the developer should check where per-message effort is accepted, when a change takes effect and how long it holds.